The Deals group of Anthropic's Sales plugin includes four skills that analyze deals. `deal-review` is a deep-dive on one opportunity, giving a health score, risks, qualification gaps and next actions. `deal-advance-gap` identifies what is missing to move a deal to the next stage and to close, with owners and dates. `deal-signals` raises alerts across the seller's book on deals gone quiet, slipping close dates, champion changes and competitor mentions. `deal-slip-scenario` models the effect on the seller's number if a deal slips, shrinks or is lost.